**Retrieving the old `cma-mcp` code**

To see the Managed Agents MCP server as it stood before it was relocated to claude-quickstarts, a reader has to go back in the history of Anthropic's claude-cookbooks repository, since the example no longer lives there. The directory to open is `managed_agents/cma-mcp`. Its last version in that repository is available at the commit with the short hash `6b671ef`, whose full hash is `6b671ef60ada2a8d3b0c07cadb424172da5135f5`.